`inferenceProvider` set to `foundry` makes Claude Desktop on 3P use Microsoft Foundry for inference. Two more things accompany it in the configuration: the Foundry resource name, held in `inferenceFoundryResource`, and exactly one credential source. The available approaches are an API key (`inferenceFoundryApiKey`), in-app Entra ID sign-in (`inferenceFoundryTenantId`, `inferenceFoundryClientId`, `inferenceFoundryAuthFlow`) and a credential helper (`inferenceCredentialHelper`).